# Code review: wrong ID passed to self-hosted work calls (Anthropic Go SDK, beta)

A pull request against a Go service that uses anthropic-sdk-go contained these calls to the beta `client.Beta.Environments.Work` methods:

```go
work, err := client.Beta.Environments.Work.Poll(ctx, environmentID, pollParams)
acked, err := client.Beta.Environments.Work.Ack(ctx, environmentID, ackParams)
beat, err := client.Beta.Environments.Work.Heartbeat(ctx, environmentID, heartbeatParams)
```

**Line 1 is correct.** `Poll` takes the environment ID and an `anthropic.BetaEnvironmentWorkPollParams`, calls GET /v1/environments/{environment_id}/work/poll, and returns `*anthropic.BetaSelfHostedWork`.

**Lines 2 and 3 pass the wrong ID.** Of the eight work methods, only `List`, `Poll` and `Stats` accept `environmentID` after `ctx`. `Get`, `Update`, `Ack`, `Heartbeat` and `Stop` expect `workID` in that position, although {environment_id} appears in their URL paths too. Both IDs are plain `string` values, so the compiler accepts the mistake. The corrected calls are:

```go
acked, err := client.Beta.Environments.Work.Ack(ctx, workID, ackParams)
beat, err := client.Beta.Environments.Work.Heartbeat(ctx, workID, heartbeatParams)
```

**Result types differ.** `Ack`, with `anthropic.BetaEnvironmentWorkAckParams`, posts to /v1/environments/{environment_id}/work/{work_id}/ack and returns `*anthropic.BetaSelfHostedWork`, as `Poll` does. `Heartbeat`, with `anthropic.BetaEnvironmentWorkHeartbeatParams`, posts to the matching /heartbeat path and returns `*anthropic.BetaSelfHostedWorkHeartbeatResponse`, so `beat` cannot be assigned to `work`.

**For the follow-up change.** The author plans three more calls, all keyed by work ID and all returning `*anthropic.BetaSelfHostedWork`. `Stop` takes `anthropic.BetaEnvironmentWorkStopParams` and posts to /v1/environments/{environment_id}/work/{work_id}/stop. `Get` (`anthropic.BetaEnvironmentWorkGetParams`) and `Update` (`anthropic.BetaEnvironmentWorkUpdateParams`) both target /v1/environments/{environment_id}/work/{work_id}, using GET and POST respectively.